**Create an API key in Claude's account** is the Claude Tag step that produces the credential for a connected tool. Sign in to the tool as Claude, create the credential that the tool's connection guide names, and copy it. It is usually an API key or a personal access token from the tool's settings. Since the credential belongs to Claude's account, whatever Claude does shows up in the tool's audit log under Claude's name.